**How can I tell from the screen whether Claude Code's `web-fetch` subagent handled a fetch? I switch between the terminal, VS Code and the Desktop app.**

Each interface has its own sign that the built-in page-reading subagent did the work.

In the terminal, the permission prompt is titled `Fetch · from the web-fetch agent`, and the line beginning with `Received` gives nothing but a size, for example `Received 87 bytes`.

VS Code displays the fetch as an **Agent** row.

The Desktop app and claude.ai/code show a row that opens a subagent pane.